**Q: Which integrations are worth connecting before I have Claude Cowork prep a vendor renewal, and what does each add?**

Three connectors fit this job, all set up under Customize → Connectors in Claude Cowork:

- **Google Drive** pulls the signed agreement, the renewal PDF and the comparable quotes from the procurement folder.
- **Brex** pulls your current spend with the vendor, so the negotiation opens with the real number and not list price.
- **Slack**, which is optional, pulls stakeholder asks and pain points from the vendor channel, so the brief covers what the business actually wants.

Permissions and access for these connectors stay under your control.